**`~/.claude/feedback-bundles/` in Claude Code**

`~/.claude/feedback-bundles/` is the local directory where Claude Code writes an archive, in place of an upload, when a user selects **Yes** on the transcript-share follow-up (the optional question after the session rating prompt). This applies to sessions on Amazon Bedrock, Google Cloud's Agent Platform, and Microsoft Foundry, and to signed-in Claude apps gateway sessions. The archive holds the same payload that would otherwise go to Anthropic. Nothing leaves the machine until the user forwards the file.